**Looking up or deleting one organization invite in the Claude API**

An invite to join an organization can be deleted while it is pending by sending `DELETE` to `/v1/organizations/invites/{invite_id}`. In the Claude API beta reference this operation is Delete Invite. Reading one invite rather than deleting it uses the identical path with `GET`: given the invite's ID, `GET /v1/organizations/invites/{invite_id}` returns that invite, and the operation is called Get Invite.